# Spend reporting and spend limits in Claude Enterprise

Two APIs work together when a Claude Enterprise administrator manages what members spend. The Usage and Cost Analytics API has a cost endpoint that reports the organization's spend over a range of dates and can break that spend down by member. The Spend Limits API reads and changes the cap that applies to each member. It serves Claude Enterprise organizations only and is not available to Claude Platform (Claude Console) organizations.

The usual order is reporting first and limits second. The cost endpoint shows which members deserve attention, and `GET /v1/organizations/spend_limits/effective` then returns the limit in force for each of them.

**Credentials.** The Spend Limits API requires an Enterprise Admin API key, and one such key can serve a workflow that spans both APIs, provided it holds every scope that the workflow uses:

| Scope | Needed for |
| --- | --- |
| `read:analytics` | The cost endpoint |
| `read:spend_limits` | Spend Limits `GET` endpoints |
| `write:spend_limits` | Spend Limits `POST` and `DELETE` endpoints |

The organization's primary owner picks these scopes when creating the key in claude.ai.

**Money.** Both APIs express every monetary value as a decimal string in minor units, meaning the small unit of the currency, such as cents. A USD spend limit with `amount="75000"` is therefore $750, not $75,000.

**Pagination.** Results on both APIs arrive in pages linked by an opaque cursor, a value that is passed back without being interpreted. A workflow that needs the entire organization sets an explicit `limit` and continues through every page, since the first page alone may leave members out.